**Picking a tool when a Slack channel's model looks wrong**

Imagine that a channel has an unexpected model configured for Claude. Each follow-up question leads somewhere different. "Which value applies now, and where is access attached?" calls for an audit with the Claude Tag API, a beta restricted to Claude Enterprise organizations. "Does this channel match the configuration in our repository?" points to syncing settings from version control. "Who made the change?" is answered by Claude Tag Activity Feed events.